**Log lines that say "429" and nothing else**

When a music school's lesson-planning assistant gets throttled by the Claude API, its log records a timestamp and the status code. The developer cannot tell from that how long the pause should have been or which allowance ran dry.

The details travel in the response headers of the HTTP 429 (`rate_limit_error`). Three are worth logging:

| Header | Meaning |
| --- | --- |
| `retry-after` | Seconds to wait before retrying |
| `anthropic-ratelimit-*-limit` | The limits that apply |
| `anthropic-ratelimit-*-remaining` | The quota still left |

The asterisk marks a family of header names, so the logger can capture everything that starts with `anthropic-ratelimit-`.

The logger has to tolerate a missing `retry-after`. A 429 caused by the usage tier's monthly spend cap does not include it, and retries then fail until access resumes. Recording the header's absence is useful evidence of its own.